**Q: I only care about a handful of events in the Zoom Video SDK for Windows. Surely I can override just those in my delegate class and skip the rest?**

A: No. The callback interface, `IZoomVideoSDKDelegate`, has 70+ pure virtual methods, and the Zoom plugin's video-sdk/windows skill says all of them must be implemented. For the ones you don't use, an empty body is enough:

```cpp
void onProxyDetectComplete() override {}
void onUserWhiteboardShareStatusChanged(IZoomVideoSDKUser*, IZoomVideoSDKWhiteboardHelper*) override {}
```

The interface changes between SDK versions. To get the complete list, open `zoom_video_sdk_delegate_interface.h` from the SDK version you are building against and implement every method declared there.